**Q: My first Claude Security plugin scan in Claude Code just finished. Where do I read the results, and what will they tell me about each issue?**

A: Look in the repository for a timestamped directory named `CLAUDE-SECURITY-<timestamp>/`, which every scan writes. The human-readable report inside it is `CLAUDE-SECURITY-RESULTS.md`. For each finding, it gives the impact, an exploit scenario, the preconditions, a confidence, an outcome-focused recommendation and a severity. The severity is one of CRITICAL, HIGH, MEDIUM or LOW, assigned from exploitability and impact along the lines of the CVSS v4.0 qualitative scale.